**Pre-flight checklist for a Claude Console WIF session with a self-managed cluster**

Before opening the Claude Console to set up Workload Identity Federation (WIF), which lets Kubernetes pods exchange cluster-signed JWTs for Claude API access, work through these four items.

1. **Confirm the issuer flag.** The Kubernetes API server must run with `--service-account-issuer`. It is on by default in most distributions. A kubeadm cluster usually sets it to `https://kubernetes.default.svc.cluster.local`. Ask the platform team when the API server configuration is out of your reach.

2. **Record the issuer URL.** The cluster publishes it in its OIDC discovery document:

   ```bash
   kubectl get --raw /.well-known/openid-configuration | jq -r .issuer
   ```

3. **Settle how signatures get checked.** Anthropic needs the cluster's JWKS, the key set used to validate token signatures, and it can obtain it in one of two ways. Either the issuer's JWKS endpoint answers from the public internet over HTTPS on port 443, or you retrieve the JWKS from within the cluster and register it in `inline` mode. One of the two must be possible before you continue.

4. **Check your Console permissions.** Your account must be allowed to create service accounts, federation issuers and federation rules in the Anthropic organization.

With all four done, open the Workload identity page at `platform.claude.com/keys/workload-identity`, click **Connect workload** and pick the **Kubernetes** tile. The wizard takes you through three resources in turn: it registers the issuer, creates a service account and creates a federation rule. The wizard is not the only route, since the Admin API accepts the same values.